**Example `POST` requests to the Claude apps gateway spend limits API**

The endpoint `/v1/organizations/spend_limits` on a Claude apps gateway accepts caps as JSON, with `amount` in USD cents. This call uses an admin write key to set an org-wide default of $500 per month for every developer:

```bash
curl -sS https://claude-gateway.internal.example.com/v1/organizations/spend_limits \
  -H "x-api-key: $GATEWAY_ADMIN_WRITE_KEY" \
  -H "Content-Type: application/json" \
  -d '{"scope": {"type": "organization"}, "amount": "50000", "period": "monthly"}'
```

The same call with the following body layers a tighter cap of $100 per day on each member of the `contractors` group:

```json
{"scope": {"type": "rbac_group", "rbac_group_id": "contractors"}, "amount": "10000", "period": "daily"}
```